The Marketing plugin for Claude can be connected to other tools via MCP, the Model Context Protocol. Its listing in the Claude plugin marketplace names Slack, Canva, Figma, HubSpot, Amplitude, Ahrefs and Klaviyo as examples of tools to connect. The stated purpose of making these connections is a richer workflow.